Someone who wants Claude both to build a new B12 website and to change one that is already live can find the two jobs covered by a single entry in the Claude marketplace on claude.com. Creation from a short description is handled by a skill called Website Generator, identified as `website-generator`. Changes to a live site go through B12 Website Editor, identified as `b12-website-editor`, which relies on Claude's browser access in Claude Cowork. These two skills make up the plugin named B12.